A restaurant cook is invited to share her views on her job, but she would rather talk in Spanish than type into a form. She asks how a spoken survey on her phone would work.

AIKKA is a smartphone voice survey tool from Pacific Community Ventures (PCV), a community lender, which built it more than three years before the Claude case study about PCV. Participation is opt-in. Clients answer open-ended questions by speaking in their native language, for up to five minutes at a time.

Each answer then goes through two steps. An engine transcribes the response into text, and Claude tags that text for sentiment, emotion and theme. The tags feed a dashboard that updates as answers arrive. Spanish is among the languages in which PCV's testing confirmed accuracy.